Offboarding a teammate, adjusting who belongs to a workspace and reviewing an organization's API keys can all be scripted on Claude Platform. None of them has to be done manually in the Claude Console (platform.claude.com). The same programmatic interface handles onboarding, member roles and invites, and it is called the Admin API. Check the organization type before building on it: Claude Console and Claude Enterprise organizations are both served, but the overview material for this API mostly describes Console organizations only.